**I'm new to this. If AI agents are already so smart, what does Anthropic think they're missing?**

Domain expertise. Anthropic's January 22, 2026 article on Agent Skills asks who you would want filing your taxes: a math genius working from first principles, or an experienced tax professional who has filed thousands of returns. Most people, it says, would pick the professional for the expertise. Anthropic compared the general-purpose agents of that time to the math genius. They were brilliant at reasoning through novel situations but were often missing important context, couldn't easily absorb an organization's expertise, and didn't automatically learn from repeated tasks. Agent Skills, folders that package domain expertise for agents, are Anthropic's way of bridging that gap.